# Worked example: swapping the Agent Proxy key file in a running cluster

An operator runs Claude Code's self-hosted Agent Proxy, the proxy for self-hosted runners, as a Deployment named `agent-proxy` with several replicas. The pods mount the key from a Secret called `agent-proxy-key`, and she needs to replace that file.

Before issuing the new key, she confirms where it will go: the context `prod`, the namespace `agent-proxy`, and a new Secret name, `agent-proxy-key-2`. She also checks that `kubectl` reaches that namespace.

Replacing a file means creating a new Secret that has the new file along with each other file the pod reads from the old Secret. Her old Secret holds only the key, so the new one needs only the key, which she enters in her own terminal at a prompt without echo. She then points the pod at the new Secret:

```yaml
volumes:
  - name: key
    secret:
      secretName: agent-proxy-key-2
      defaultMode: 0440
```

With the Deployment changed, she waits for the rollout from a shell that has cluster access. The command takes her context, namespace, and Deployment name:

```bash
kubectl --context 'prod' -n agent-proxy rollout status deployment/agent-proxy
```

The success message appears, and she runs `kubectl get pods` in the `agent-proxy` namespace. One pod is still `Terminating`, so she holds off. When none has that status, she checks the proxy, going through each pod by name because there are several replicas.

The old Secret stays in place through all of this. She deletes `agent-proxy-key` only after two results: the `API:` line of `doctor`, run in the proxy's container, passes, and a session works through the proxy.